Anthropic receives read access to your cloud when you link an account so that your organization's programs can apply where you use Claude. What that access covers isn't identical across AWS, Google Cloud, and Microsoft Azure, and it doesn't have to be permanent, since you can take it away afterward. The setup step that provides it is called granting verification access.